**One reference point for every fallback entry**

Suppose a request goes to Claude Opus 5.6 and names `claude-opus-5-5` and then `claude-opus-5` as models to take over after a refusal. Both names are tested against the models permitted for Claude Opus 5.6. The second name is not tested against what Claude Opus 5.5 permits. A named model also fails the test when the caller has no access to it. This is how Claude Platform checks the entries of a `fallbacks` list.